**Q: Our designer sent me fonts, logos, icons, the original Photoshop and Illustrator files, and some button code. Where does all of it go in a design system folder for Claude Desktop on 3P?**

A design system for Claude Desktop on third-party (3P) sorts these into three folders:

- `fonts/` takes font files in `.woff2`, `.woff`, `.ttf`, or `.otf` format. Add a font only if its license allows you to share it.
- `assets/` takes logos, icons, and pictures, with a separate folder for each group.
- `components/` is optional and takes interface parts written as code, which is where the buttons belong.

The Photoshop and Illustrator originals stay out. Design source files such as `.ai`, `.psd`, and `.tiff` shouldn't be included in `assets/`.